**What the caller unpacks after a definitions-based moderation call to Claude**

A flag, a list of violated categories and an explanation come back together as one tuple. When nothing was violated, the list is `[]` and the explanation is `None`, as this Python code shows (`assessment` is Claude's parsed JSON reply):

```python
contains_violation = assessment["violation"]
violated_categories = assessment.get("categories", []) if contains_violation else []
explanation = assessment.get("explanation") if contains_violation else None

return contains_violation, violated_categories, explanation
```

Behind the tuple is one `client.messages.create` call containing one user message, with `max_tokens=200` and `model="claude-haiku-4-5-20251001"`, a Haiku model that lowers costs. These lines end Anthropic's `moderate_message_with_definitions` example.